During code review, a platform engineer named Kwame flags a colleague's pull request. The service is a Model Context Protocol (MCP) server reached over HTTP, and it writes its log lines to standard output. Kwame remembers that this once broke another MCP server on the team, so he asks for it to be removed.

The rule he remembers depends on the transport. For HTTP-based MCP servers, logging to standard output is fine, since it does not interfere with HTTP responses. The prohibition applies to STDIO-based MCP servers, where writing to stdout corrupts the JSON-RPC messages and breaks the server. Kwame checks how his colleague's server is served, confirms it is HTTP-based, and approves the logging. He adds a note that if the server is ever run over STDIO, the stdout logging has to go.